**Handover note: how our shipping agent gets its carrier API secret**

To whoever maintains this next: our agent runs on Claude Managed Agents (beta) and makes outbound requests to a shipping carrier that requires a secret. Here is how the secret is wired in and how to inspect the setup.

We keep the secret in a vault, the Managed Agents container in which Anthropic manages credentials on our behalf. Each session we start receives the vault through `vault_ids`.

The secret is stored as a credential of the `environment_variable` type. We chose that type because the value has to go into outbound requests, and such credentials are substituted into those requests at egress.

Two calls built the setup, each a `POST` to a collection path:

```
POST /v1/vaults                          CreateVault
POST /v1/vaults/{vault_id}/credentials   CreateCredential
```

Switching the method to `GET` on those same paths turns them into listings. `GET /v1/vaults` (ListVaults) shows the vaults, and `GET /v1/vaults/{vault_id}/credentials` (ListCredentials) shows the credentials in ours.

To look at a single object, add its ID:

```
GET /v1/vaults/{vault_id}                               GetVault
GET /v1/vaults/{vault_id}/credentials/{credential_id}   GetCredential
```

GetVault gives you the details of the vault itself. GetCredential gives you the metadata of that one credential. In our Python code these two reads are `client.beta.vaults.retrieve` and `client.beta.vaults.credentials.retrieve`.